A manager who runs a small data platform group has noticed that her engineers spend most of their week reacting to broken jobs and complaints. She wants to see how another team uses an AI coding tool for that kind of work, and she needs something she can watch whenever her calendar allows.

Anthropic offers an on-demand webinar on claude.com titled "Claude Code for Data Engineering". It covers how Anthropic's own data engineering team hands much of its reactive work to Claude. The session does two things: it walks through the failure modes to watch for, and it demos the Claude Code workflows that the team uses every day. It is found at https://claude.com/resources/webinars/claude-code-for-data-engineering.